`toolRunner(session.id, { tools, maxIdleMs })`, under `client.beta.sessions.events` in the TypeScript SDK, builds the Claude Managed Agents session tool runner, which executes allowed custom tool calls. Setting `maxIdleMs: 0` means no idle timeout. A `for await` loop drives the runner, `call.isError` and `call.name` identify failed calls, and `runner.abort()` stops it. Below, `runTests` is a tool defined with `betaZodTool`.

```typescript
const runner = client.beta.sessions.events.toolRunner(session.id, { tools: [runTests], maxIdleMs: 0 });
async function runTools() {
  for await (const call of runner) if (call.isError) console.error(`${call.name} failed`);
}
```